# Decision guide: rolling out the console on a self-hosted Claude Managed Agents server

**Do you have access?** Self-hosted Claude Managed Agents is requested from your Anthropic account team.

**Do people need a browser interface?** The console is a webpage served at the server's API address. It covers creating agents, running sessions, and managing environments, credential vaults, memory stores, and skills without an SDK or CLI. A typical run goes from **Agents** to **Create agent** (choose a starting point like **Blank agent**, name it, click **Create agent**), then **Start session**, an environment, and **Create session**. Messages go in the box at the bottom of the session page, which updates as the agent works.

**Is this a trial or a team deployment?** For a trial on one machine, the release includes a mock sign-in provider. For real use, an administrator does a one-time setup: single sign-on with the terminal login, HTTPS for the console, and the console's address added to the identity provider application. If the console reports that logging in isn't set up on this server, that administrator task remains to be done.

**What will each person see?** Roles apply as in the API. Administrators see the whole server. The `developer` and `user` roles see every environment, plus only the agents, sessions, vaults, memory stores, and skills they created under their own sign-in. Agents and sessions made with the server API key are visible to administrators alone.

**Is API access enough?** The console is on by default. To disable it, add this to the settings file (including the `console` section if there is none) and restart your servers. Agents and sessions still work through the API afterward.

```yaml
console:
  serve: false
```